Preserved thinking is one reason to leave alone whatever the Claude SDK tool runner (beta) has already sent. On models with preserved thinking, an edit to the system prompt, the tools or an earlier message invalidates the thinking blocks that come after the edit. The following request can then get a 400 error. This can happen even when you never asked for thinking.